# Walkthrough: verifying a Claude Tag configuration script against the Activity Feed

A script uses the Claude Tag API (beta, Claude Enterprise organizations only) to configure an existing Slack channel and then to edit a Bundle. The Compliance API is on, so the Activity Feed records both steps.

**Step 1: change a channel setting.** A person added Claude to this channel, and it had no settings at that time. The resulting `ccr_agent_updated` event lists `is_virtual` in `updated_fields` beside the changed setting. That name isn't a setting. It shows that nobody had stored a setting or attached a Bundle there before the request. Channels set up without settings by Claude's first use or by the API can show it too. So can a workspace where Claude was never used, unless connecting its Enterprise Grid set it up.

A teammate points out that she had picked a reply mode in Slack and that a read returned it. That choice doesn't count as a stored setting for `is_virtual`. Neither does the starting model of a code channel, meaning a channel started from another channel.

**Step 2: give the Bundle write access to a repository.** The `ccr_agent_proxy_profile_updated` event lists `github_installation_permissions`. A plugin change would list `plugin_ids`, and an instructions change would list `system_prompt_addendum`. This Python check looks for the repository:

```python
def gained_write_access(event, repo_id):
    for item in event.get("github_access_changes", []):
        if repo_id in item.get("repo_ids_added", []):
            return True
        if item.get("repos_truncated"):
            return None  # the list was cut, so the answer is unknown
    return False
```

Each item covers one GitHub organization. The check matches GitHub IDs because a name in `repos_added` can be out of date. Read-only changes use `read_only_repo_ids_added`, `read_only_repo_ids_removed`, and `read_only_repo_ids_truncated`.